Midway through the semester, a professor takes over a family law clinic from a colleague on leave. She wants a list of student drafts awaiting sign-off, so she runs `/legal-clinic:supervisor-review-queue`. Her colleague had not chosen the formal review queue when setting up the Claude for Law School Clinics plugin (legal-clinic), from Anthropic's claude-for-legal repository.

The supervisor-review-queue skill first checks the supervision style in `~/.claude/plugins/config/claude-for-legal/legal-clinic/CLAUDE.md`. When the style is not "formal review queue", it tells Claude to answer with this template:

"The clinic is set up for [flags/lighter-touch] supervision — there's no formal queue. [Professor] reviews through [the clinic's existing structure]. To switch to a formal queue, edit CLAUDE.md → Supervision style."

So she learns which supervision model is in force, that no formal queue exists, and that editing Supervision style in CLAUDE.md is how to get one.